Claude Cowork is Anthropic's product for collaborating with Claude on shared workspaces and long-running tasks, which is how the Claude Help Center describes it. The description names two things: a workspace that is shared, and work that runs for a long time. Features of Claude Cowork include projects for organizing tasks, scheduling for recurring tasks, live artifacts, and a built-in browser.